# Worked example: preparing a CI container for Claude Code

A team runs Claude Code in a CI container that has no terminal and sets `CI=true`. The job runs `claude ultrareview` and a `claude -p` step. Its launch script exports four variables first:

```bash
export CI=true
export CLAUDE_CODE_DISABLE_POLICY_SKILLS=1
export CLAUDE_CODE_DISABLE_TERMINAL_TITLE=1
export CLAUDE_CODE_DISABLE_ULTRAREVIEW_TRUST_CHECK=1
export CLAUDE_CODE_DISABLE_UNCHECKED_ACTIONS_ERROR=1
claude ultrareview
```

The container image includes a system-wide managed skills directory, but this job should run without the skills that the operator provisioned there. `CLAUDE_CODE_DISABLE_POLICY_SKILLS=1` skips loading them, which suits container and CI sessions of this kind.

With `CLAUDE_CODE_DISABLE_TERMINAL_TITLE=1`, Claude Code doesn't update the terminal title from the conversation, skips the background request to the small/fast model that generates a session title, and sends no status reports to the terminal.

Without the third variable, `claude ultrareview` can exit with `Error: Workspace not trusted` when there is no terminal or when `CI=true`. `CLAUDE_CODE_DISABLE_ULTRAREVIEW_TRUST_CHECK=1` (Claude Code v2.1.309 or later) prevents that exit, although the command still asks when it is able to. From v2.1.314 the same variable also skips the trust check in `/ultrareview` and `/code-review ultra`. The team sets it in the launch script and not in a settings `env` block, and uses it only because every review in this job starts in a folder that they trust.

The last variable concerns the `claude -p` step. `CLAUDE_CODE_DISABLE_UNCHECKED_ACTIONS_ERROR=1` (v2.1.337 or later, read from the launch environment only) leaves the `is_error` field of a `success` result false when a `claude -p` or Agent SDK run finishes after auto mode couldn't check an action. The script still handles exit code 1, which `claude -p` can return with text or JSON output if auto mode's safety check doesn't run for the session.